The incident lifecycle in Anthropic's oncall-kit has four states, with the full text kept in `templates/ONCALL.md`. Two are open, `active` and `stale`, and two are closed, `mitigated` and `resolved`. In the fictional webshop example, humans move all states. That example's time windows were set in the Interview phase: a stale nudge after 24h of quiet, which requires three-leg evidence, and the handoff "zombie list" at 72h.